**Third-party platforms and spoken prompts in Office**

An organization that connects Claude for M365 through Amazon Bedrock, Google Cloud Vertex AI, Microsoft Foundry, an LLM gateway, or another third-party platform does not get Claude's voice input for prompts. This holds even when its users run desktop Excel, PowerPoint, Word, or Outlook. The voice input in question is the Claude for M365 dictation feature, and direct Claude authentication is the only connection type that supports it.